# A conversation about turning on Full content for Claude API traces

Two engineers discussed the content mode, the OpenTelemetry setting that decides whether spans from the Claude API and the Anthropic SDK include prompts and responses.

**Priya:** Our traces show timing and token counts, but I can't tell why a run failed.

**Tom:** We're on Metadata only, the default. Full content would let you see the cause of a failed or slow run, read entire conversations, and build evals from real traces. In the SDK the two values are `metadata_only` and `content`.

**Priya:** Is that one switch for the organization?

**Tom:** No. Every destination has a mode, chosen when it's added, and every SDK client has one in its configuration.

**Priya:** Who keeps the text afterward?

**Tom:** The observability platform does, under its own access and retention settings. Those need checking against the organization's requirements.

**Priya:** Would an organization with zero data retention be locked out?

**Tom:** It can still use Full content. For Messages API requests, the API holds exported content in memory only, until it reaches the destination. Claude Managed Agents is different: it isn't eligible for zero data retention, and OpenTelemetry doesn't alter how its data is retained.

**Priya:** Does anything override the mode?

**Tom:** A HIPAA or FERPA data-handling restriction with Anthropic does. Under one of those, destinations export only metadata whatever mode they're set to. They also drop `user.id`, the `custom_id` on batch requests, and refusal categories. Spans that the SDK emits aren't affected.